**Q: Ran low effort in the morning and high effort after lunch on the Claude API. High came out slower. Can I trust those timings?**

Not for seconds. Response times depend on traffic load, time of day and the network, in addition to the model and workload. When one effort level runs to completion before the next begins, a difference between morning and afternoon conditions gets mixed into the difference between levels.

Repeat the sweep on your eval with the levels interleaved in time: run a task at low effort, then a task at high effort, and keep alternating so that every level meets similar conditions. The eval is still the place to compare levels, since effort (how many tokens Claude spends) trades capability for tokens and quality has to be scored with the timing.